**Q: Is one CCU some fixed number of tokens? I'm trying to convert 12,500 CCU into something meaningful.**

A CCU measures money, not tokens, and 12,500 CCU equals $125.00 USD. The Claude Consumption Unit (CCU) has a fixed price of $0.01 USD, so every 100 CCU stand for $1.00 USD of fees owed, calculated after any discounts are applied.

The unit exists solely for invoicing on Marketplace Platforms such as Claude Platform on AWS and Claude in Microsoft Foundry. On those platforms, usage is invoiced in CCUs in place of the per-MTok (per million tokens) format. How many tokens a CCU corresponds to depends on the model and feature, since token usage is first rated in USD at per-model, per-feature rates and only then converted to CCUs.